**Q: SDK question. If I send a `set_model` control request while Claude Code is in the middle of a turn, when does the switch take effect?**

In Claude Code 2.1.212 and later, it takes effect at the next model round-trip. That release changed headless and SDK sessions to apply a `set_model` control request mid-turn, so the next round-trip to the model uses the new model. The earlier behavior was to wait for the next turn before switching. The release note describes this change for headless/SDK sessions specifically.